**We already have an AWS account with plenty of workloads in it. Should Claude Code on Bedrock go in there, or somewhere separate?**

The recommended setup is a dedicated AWS account created for Claude Code. A separate account makes two jobs simpler when Claude Code runs through Amazon Bedrock: tracking costs and controlling access.

Whichever account you choose needs Amazon Bedrock access enabled, access to the Claude models you want to use (Claude Sonnet 4.6, for example), and an IAM policy granting the permissions Claude Code requires. Enabling Anthropic models means opening the Model catalog in the Amazon Bedrock console, selecting an Anthropic model, and submitting the use case form, which you do once per account.